**Glossary: five terms from code execution on the Claude API**

**Container.** The isolated, sandboxed environment in which the server-side code execution tool runs Claude's code. A container can serve more than one request. Reusing it preserves files, and with programmatic tool calling (where Claude's script calls tools from inside the container) it preserves Python variables as well.

**`container.id`.** The identifier that makes reuse possible. An application extracts it from one response and passes it with subsequent requests that should see the same state.

**`allowed_callers`.** A list on a tool in which code execution can be named. `web_search_20260209` and later web search versions name code execution there by default, so a developer using those versions gets this arrangement without configuring it.

**`code_execution_tool_result`.** One of two response block types that hold the output of executed code; the other is `bash_code_execution_tool_result`. It becomes possible when some other tool in the same request lists code execution in `allowed_callers`. Because of the default described above, a request with `web_search_20260318` can produce this block.

**`encrypted_code_execution_result`.** A result that can appear inside a `code_execution_tool_result` block. Its output field is named `encrypted_stdout`, and that field takes the place of `stdout`.

The last three entries form a chain. A web search tool dated `_20260209` or later lists code execution as an allowed caller, that listing makes the second block type possible, and the block may hold the encrypted result. Response-handling code for such requests therefore needs to recognize both block types and both output field names.